Real-time streaming to a SIEM with correlation capabilities is the Advanced tier of action logging in Anthropic's guide "Zero Trust for AI agents". Logs are streamed to the SIEM, which provides centralized security monitoring. There, agent activity is correlated with other security events, and suspicious patterns raise alerts in real time. The guide says this visibility and correlation let an organization understand not only what has happened but what is happening currently, and identify trends.